One short command tells a contributor whether Docker is up:

```bash
docker ps
```

The time to run it is ahead of any use of `act`, a tool among the project's prerequisites, because Docker needs to be running first. The advice appears as the Docker Issues entry in CONTRIBUTING.md for Claude Code Action, the Claude Code action for GitHub pull requests and issues kept at anthropics/claude-code-action.